**PagerDuty plugin for Claude Tag**

The PagerDuty plugin, available from Anthropic's plugin marketplace, is the companion to the PagerDuty connector in Claude Tag. Its role is to let Claude know how to call the PagerDuty API. The connector is where the API key and the allowed website are entered, and an admin should set up the plugin together with it so that Claude can read incidents and on-call schedules through that API.